**Q: Claude Sonnet 5.6 sometimes returns no answer text at all, yet I'm charged for output. What's going on?**

Look at the stop reason on the Messages API response. With Claude Sonnet 5.6, thinking is billed as output, and it counts toward `max_tokens`, the request's output limit. If thinking uses up that allowance, the response ends with `stop_reason: "max_tokens"` before the model writes any text.

Have your code inspect the value on each response. In the Python SDK:

```python
response = client.messages.create(
    model="claude-sonnet-5-6",
    max_tokens=4096,
    messages=[{"role": "user", "content": "..."}],
)
print(f"Stop reason: {response.stop_reason}")
```

For code that previously ran without thinking, start at `low` effort and raise `max_tokens`: by about 16,000 for coding, agents and documents, or about 1,024 for classifiers and for chat and support.